An append-only history is a conversation whose earlier turns are never altered; new content goes only at the end. Code that constructs the `messages` array itself should work this way on Claude Mythos 5.2, because editing earlier turns invalidates thinking blocks. It also keeps the prompt cache warm. To check existing code, run a session against `claude-mythos-5-2` with the `thinking-binding-controls-2026-08-01` beta header and `prefix_mismatch_behavior: "drop_block"`, log `input_transformations`, and fix each `prefix_binding_mismatch` entry.